Background work in Claude Code is activity that keeps sending requests while you aren't typing. It includes a `/loop`, a goal's check after every turn, and Claude's own subagents, which are the helpers it delegates tasks to and which run in the background by default. Keeping an eye on these is one of the usual fixes when a session's cost runs higher than it should.